# Code review: a Claude Code telemetry setup script

The author wants to study how the team words its prompts, with events going to a second collector and response text left out.

```bash
export CLAUDE_CODE_ENABLE_TELEMETRY=1
export OTEL_METRICS_EXPORTER=otlp
export OTEL_LOGS_EXPORTER=otlp
export OTEL_EXPORTER_OTLP_PROTOCOL=grpc
export OTEL_EXPORTER_OTLP_ENDPOINT=http://localhost:4317
export OTEL_EXPORTER_OTLP_LOGS_ENDPOINT=http://localhost:4318/v1/logs
export OTEL_EXPORTER_OTLP_HEADERS="Authorization=Bearer token"
export OTEL_LOG_USER_PROMPTS=1
export CLAUDE_CODE_OTEL_CONTENT_MAX_LENGTH=262144
```

**Responses will be logged.** `OTEL_LOG_ASSISTANT_RESPONSES` is unset, so it takes the value of `OTEL_LOG_USER_PROMPTS`, and response text lands on `assistant_response` events. Add `export OTEL_LOG_ASSISTANT_RESPONSES=0`.

**The logs override is half done.** `OTEL_EXPORTER_OTLP_LOGS_ENDPOINT` replaces the general endpoint for logs, but logs still use the general `grpc` protocol. If that collector takes HTTP, add `OTEL_EXPORTER_OTLP_LOGS_PROTOCOL=http/protobuf`. Metrics have the matching pair, `OTEL_EXPORTER_OTLP_METRICS_ENDPOINT` and `OTEL_EXPORTER_OTLP_METRICS_PROTOCOL`.

**Headers follow a different rule from endpoints.** The general `Authorization` header goes to both collectors. `OTEL_EXPORTER_OTLP_LOGS_HEADERS` and `OTEL_EXPORTER_OTLP_METRICS_HEADERS` are combined with `OTEL_EXPORTER_OTLP_HEADERS`. To keep a header on one signal, put it only in that signal's variable.

**Please confirm the larger content limit.** The default of 61440 UTF-16 code units (60 KB, truncation marker included) suits backends that cap attribute values at 64 KB. Keep `262144` only if the backend accepts values that large. The limit applies to attributes such as model responses, tool content, system prompts and raw API bodies, and a lower number reduces telemetry volume.

**The follow-up plan won't work.** The description proposes adding `OTEL_LOG_MANAGED_SETTINGS=1` to project settings. Claude Code ignores that variable in project or local settings. It is off by default, needs v2.1.274 or later, and adds the redacted managed settings plus a SHA-256 digest of the pre-redaction settings to managed settings resolved events.